# A quota ledger: what failed Compliance API requests cost

Failed calls to the Claude Platform Compliance API are not all free. Each parent organization has a shared limit of 600 requests per minute across all its keys and all `/v1/compliance/*` endpoints. The Security posture endpoint adds a lower limit of its own, also keyed to the parent organization. This ledger prices six requests that returned no data.

| Request | Shared limit | Security posture limit |
| --- | --- | --- |
| Sent with a missing or unrecognized key | 0 | 0 |
| Sent with a Claude API key rather than a Compliance Access Key or Admin API key | 0 | 0 |
| Valid key, scope missing, any endpoint except Security posture (403) | 1 | Not applicable |
| Valid key, scope missing, Security posture (403) | 0 | 0 |
| Security posture call refused by that endpoint's own limit (429) | 1 | Refused it |
| Security posture 404 of the kinds listed below | 1 | 1 |

Order of checks explains the entries. Authentication failures are turned away ahead of the rate limiter. Most endpoints charge a quota unit and then return the scope 403, while Security posture tests scope first. A Security posture call that the shared limit admits is then counted by the endpoint's limit too, so a refusal there has already spent a shared request.

The 404 row applies when Security posture isn't available to the requested organization, when the Security posture page has been turned off for it, or when the endpoint doesn't serve it.

These charges reduce the budget left for other jobs. A team that polls the Activity Feed on a schedule should add up traffic from every key, linked organization and concurrent worker, hold the total under the shared limit, and slow down as `anthropic-ratelimit-requests-remaining` falls.